**Helping Claude decide when and how to call a tool**

More context about a tool improves Claude's judgment of when and how to use it. For a stock price tool, that means stating that it returns the latest trade price in USD, that it suits questions about a stock's current price, what the ticker parameter means, and that it gives no other company information. It also helps to say when the tool is the wrong choice. All of this takes at least 3–4 sentences, more for complex tools. In the Claude API it goes in `description`, the leading factor in tool performance by far.